**Q: Which parameter forces Claude to reply with just one token?**

Use `max_tokens` and set it to 1. With that value, Claude's response is limited to a single token:

```
"max_tokens": 1
```

This answer comes from the end-to-end evaluation in the Claude Cookbook "Retrieval augmented generation" guide, published July 2, 2024, which tests a RAG system built on the Claude Documentation. The reference answer and the pipeline's generated answer were phrased a little differently, but both said that `max_tokens` with a value of 1 is how you restrict Claude's response to one token. The judge model, Claude 3.5 Sonnet, marked the generated answer correct.